**Email to user ID in Claude Enterprise, Python. And is it an exact match?**

List users filtered by email, using an Enterprise Admin API key with `read:members`:

```python
client = anthropic.Anthropic()

users = client.organization.users.list(email="departing@example.com")

for user in users:
    print(f"{user.id}: {user.email} ({user.role})")
```

Each result gives you `user.id`, `user.email` and `user.role`. The match isn't strictly exact, because it tolerates variants of the same address. Read the printed result and confirm it is the person you mean before passing the `id` to `POST /v1/organizations/users/{user_id}/sign_out`, the beta endpoint that signs a member out everywhere.